A data engineer called Tomasz added `multi_file_format=zip` to every Artifact version download and piped each response straight into an unzip step. Some downloads now fail there with a complaint that the file is not an archive.

The Compliance API endpoint Download Code Artifact Version Content, `GET /v1/compliance/apps/code/artifacts/{artifact_id}/versions/{version_id}`, treats that parameter as a request for a ZIP when a version cannot be returned as a single file. Any other version can still arrive as one plain file, even with the parameter set.

To tell the two apart, Tomasz should read the file name in the `Content-Disposition` response header and check whether it ends in `.zip`. An archive is named `{artifact_id}-{version_id}.zip`. Otherwise the name is `{artifact_id}-{version_id}.txt`, whatever the content actually is. His pipeline unzips only in the first case and saves the body directly in the second.